**Decision guide: which cloud provider for the Claude Code GitHub Action?**

Start with one question: where does your organization already have Claude model access? The Claude Code GitHub Action can run inference through Amazon Bedrock, Google Cloud's Agent Platform, or Microsoft Foundry, and you should pick the provider where that access exists. The setup steps differ only in the cloud-side configuration.

Whichever you pick, you need admin access to the repository where the action runs, because you install a GitHub App and add secrets there. You also need permission to create identity resources in the cloud account. The table compares the rest.

| Provider | Model access required | Identity resources you must be able to create | Action input |
| - | - | - | - |
| Amazon Bedrock | Access granted to Claude models | IAM roles and OpenID Connect (OIDC) identity providers | `use_bedrock: "true"` |
| Google Cloud's Agent Platform | A project with the Agent Platform API enabled and access to Claude models | Workload Identity Federation resources and service accounts | `use_vertex: "true"` |
| Microsoft Foundry | A Foundry resource with a Claude model deployment | Microsoft Entra applications | `use_foundry: "true"` |

Bedrock carries an extra condition. A cross-region inference profile, such as a model ID that begins with `us.`, needs model access granted in every region of its region group.

After deciding, you state the choice with a single input in the `with:` block of the `anthropics/claude-code-action` step. The input for Google Cloud's Agent Platform is named `use_vertex`, so a team on that provider writes:

```yaml
with:
  use_vertex: "true"
```